**I fetched a JPEG in Python. Can I drop the raw response bytes straight into `data`?** *I assumed "base64 source" was just a label and any bytes would do.*

The `data` field of a `base64` source in the Claude Messages API takes the encoded image as a string, so there are three steps: fetch the bytes, encode them, and decode the result to text.

```python
import base64
import httpx2

image_url = "https://platform.claude.com/docs/images/vision-example.jpg"
image_data = base64.standard_b64encode(httpx2.get(image_url).content).decode("utf-8")

image_block = {
    "type": "image",
    "source": {"type": "base64", "media_type": "image/jpeg", "data": image_data},
}
```

`.content` gives the bytes, `standard_b64encode` encodes them, and `.decode("utf-8")` produces the string. Send `media_type` alongside `data`. Then place `image_block` in a `user` message's `content` array, next to a `text` block that holds your question.